**Bringing personal and company-wide skills into a sandbox**

Letting people upload skill directories in a web UI, taking skill URLs or packages in the agent's settings, and cloning a configuration repository are three example ways to supply skills to an agent that runs in a container or on a remote server. Such external provisioning is needed because that agent cannot read the user's local filesystem and some skills are simply absent from its sandbox. In Agent Skills, the scopes that need this treatment are the user-level and organization-level ones.